**Can a denied spend limit request be reopened? And can one person stack up several requests in our queue?**

The answer to both is no. A spend limit increase request is what a Claude Enterprise member creates by clicking "request more usage" in claude.ai. In the Claude Enterprise Admin API (public beta, available on Enterprise plans with usage credits enabled), it has one of three statuses: `pending`, `approved` or `denied`. Both `approved` and `denied` are terminal, so a resolved request keeps its status and doesn't return to `pending`.

Each member has at most one `pending` request at a time. When you work through the queue, you will never have two open requests from the same person to reconcile.